**Q: I think our MCP tunnel's TLS key may have leaked. What do I do, in what order?**

For MCP Tunnels (private beta), follow these steps whenever tunnel credentials, TLS keys or any other part of the system may be compromised:

1. Stop the deployment immediately, with `helm uninstall` or `docker compose down --timeout 0`.
2. Remove the MCP servers from Claude under Organization Settings → Connectors.
3. Archive the tunnel via the API.
4. Contact Anthropic so they can investigate.
5. Re-provision a fresh tunnel and rotate the OAuth tokens on your MCP servers.
6. Review logs before restoring service.

The archive call needs the tunnel ID and a fresh API token, which you revoke when finished:

```shell
curl -X POST "https://api.anthropic.com/v1/tunnels/${TUNNEL_ID}/archive" \
  -H "Authorization: Bearer $API_TOKEN" \
  -H "anthropic-version: 2023-06-01" \
  -H "anthropic-beta: mcp-tunnels-2026-02-24"
```